Two values kept on your side decide whether Compliance API data about Anthropic's Access Transparency events can be trusted. You derive the first yourself by placing your organization UUID in `axt.anthropic.com/<your organization UUID>`, which gives the log's origin. You saved the second last time: a checkpoint, meaning a signed commitment to the log's contents. Keys, proofs and checkpoints coming back from the API carry no trust until they verify against those two. This is the trust model of the Access Transparency transparency log (beta), and the checking takes place on your own systems.